**New to this: can I limit what each scheduled run of my agent spends?**

Yes. A Claude Managed Agents scheduled deployment (beta header `managed-agents-2026-04-01`) runs an agent on a cron schedule and creates a session per firing. It accepts the same `budget` object that a session does:

```json
{
  "budget": {
    "type": "limit",
    "max_list_cost": {"amount": "500", "currency": "USD"}
  }
}
```

Note the units: `amount` is a string in cents, so `"500"` is $5, and `USD` is the only currency. When the schedule fires, the cap is copied onto the newly created session, and from then on that session behaves exactly like any other budgeted session. Because each fired session receives its own copy, the amount is a cap for each run's session.